The write credential for the beta IP allowlist endpoints of the Claude Admin API, meaning any credential able to replace the list, carries two opposite risks. It can widen the list until every IPv4 address is admitted. It can also narrow the list so that every system the allowlist covers is blocked except its own, and in a Claude Console organization that includes production API traffic. In Claude Enterprise, an Enterprise Admin API key with the `write:ip_allowlist` scope continues to work after the person who created it changes role or leaves.